`read`, `write` and `connect` are keyword arguments of `anthropic.Timeout`, which the Anthropic Python SDK accepts in place of a float so that each phase of a Claude API request has its own limit.

```python
import anthropic

client = anthropic.Anthropic(
    timeout=anthropic.Timeout(60.0, read=5.0, write=10.0, connect=2.0),
)
```

Since version 1.0 of the SDK, `anthropic.Timeout` is `httpx2.Timeout`. A similarly named `httpx.Timeout` from the `httpx` package is not a substitute: it is rejected or fails at request time.